At a logistics company, team leads run daily calls, and engineer Hana Okafor is building them an iPhone app to start those meetings themselves. Her open questions are how the app should launch a meeting as the person in charge, and when it should show the controls for running the room.

The Zoom plugin, a partner-built Claude plugin in Anthropic's knowledge-work-plugins GitHub repository, describes an internal host app scenario in its iOS Meeting SDK skill. It has three parts. The app uses the host start flow with `ZAK`. Moderator tools are enabled only after host privilege has been confirmed. Policy checks are applied for recording and for participant management.

Following it, Hana has the app start each meeting through the host start flow using `ZAK`, keeps moderator tools disabled until host privilege is confirmed, and adds policy checks around recording and managing participants.